Thinking blocks are content blocks that can come first in a Claude Haiku 5.5 response, ahead of the answer. Messages API code should therefore choose blocks by their `type` field and not by position. By default, each thinking block has a `signature` and an empty `thinking` field. Summarized thinking, which Claude Haiku 4.5 returns, has to be requested on Claude Haiku 5.5:

```json
"thinking": { "type": "adaptive", "display": "summarized" }
```